**Troubleshooting session creation in Claude Managed Agents**

These entries concern `client.beta.sessions.create` in the TypeScript SDK for Managed Agents (beta `managed-agents-2026-04-01`). A session runs an agent in an environment, and its *resources* are the files, GitHub repositories and memory stores attached to it.

**The create call fails before the agent has done anything.**
Look at the resources. They are resolved while the session is being created, so a wrong `file_id` or a repository that cannot be reached produces an error on the create request itself, not partway through a run. Correct the ID or the repository access and create the session again.

**The create call succeeded, but nothing is happening.**
That is expected when no `initial_events` were supplied. Creation alone only registers the session. It starts no work and provisions no sandbox; the sandbox is brought up the first time the session needs it.

**The resource list is very long.**
Count entries by type. One session accepts no more than 999 file resources and no more than 8 resources of `type: "memory_store"`, the kind that keeps memory persistent from one session to another. Attaching several GitHub repositories is supported, so a second or third repository is not the problem.

**New sessions cannot use an environment that older sessions still run on.**
The environment may have been archived through `POST /v1/environments/{id}/archive`. An archived environment is read-only: it lets existing sessions continue and cannot be referenced by new ones. The state cannot be reversed, so point new sessions at a different `environment_id`.